Choosing how a printed item is finished and which extras go with it can be handled in a chat with Claude. A user specifies a product as far as its finishing options, finds the accessories and add-ons that are relevant to it, and attaches them to whichever product they are ordering. The integration behind this is the Print.com connector for Claude, published by Print.com BV.